**An archived workspace can block linking**

Linking a customer fails at the code exchange if the app's default workspace is archived or missing, or if the operator service account isn't a member of it. The error description names the workspace problem, and the fix in the Claude Console is picking an unarchived workspace that includes the account, such as the built-in **Default**. An app with no operator service account at all sees `the client is not registered for this grant` and needs one chosen. Claude Platform OAuth linked billing (beta) returns `unauthorized_client` in all these cases.